**We already have client-side fallback middleware on our SDK client. Can I add the `fallbacks` field as a second safety net?**

Not on that client. Mixing the two makes the SDK raise an error, so send server-side fallback requests (beta, `server-side-fallback-2026-07-01`) from a client that has no middleware.

Three other places reject the field. Batch processing doesn't accept `fallbacks`. Token counting doesn't either, so count once for each model, using that model's ID. And a request that carries a fallback credit token can't include `fallbacks` too. That last restriction is only about what you send: a request with `fallbacks` that ends in a refusal can still give you a token in return.